**I need to migrate roughly 500 files and I don't trust a single pass to get it right. A few subagents won't cut it. What scales beyond that in Claude Code?**

A dynamic workflow. It is a script that launches many subagents, the delegated workers that each run in their own context, and cross-checks what they return. The plan lives in the script, so coordination doesn't rest on Claude's turn-by-turn judgment. Reach for one once a job has outgrown a handful of subagents, calls for more than one pass, or needs findings verified against each other. A 500-file migration like yours is a typical case, along with a codebase-wide audit, research that must be cross-checked, or a plan drafted from several angles.